**I've got a fix in mind for the anthropics/claude-for-financial-advisors repo. If I open a pull request, someone at Anthropic will look at it fairly soon, won't they?**

Probably not, because the repository is not actively monitored. Its maintenance status calls it a reference implementation that is not accepting contributions, and issues or pull requests may go unanswered. CONTRIBUTING.md is still worth reading: it explains how the plugin is put together, sets out the design rules to keep if you fork or adapt it, and states the CLA requirement that applies in case a pull request is ever reviewed. Security vulnerabilities follow a separate route, and SECURITY.md describes how to report them.